A plant engineer adapting Anthropic's Claude for Manufacturing plugin schedules the morning report and worries that each run will spawn a fresh dashboard, since nothing remembers yesterday's. The plugin's live-dashboard rules address this directly: scheduled runs start in a fresh session with no memory of earlier runs, so the skill finds the dashboard every time rather than assuming.

The lookup has three steps, in order. First, the skill checks the `## Dashboards` line on the Open work page and, if a URL is stored there, calls `read` on it; a successful read identifies the dashboard. Second, if no URL is stored or it no longer opens, the skill calls the `Artifact` action `list`, matches the fixed title exactly, and writes the URL it found back to that line. Third, it creates a new dashboard, and only when both earlier steps find nothing.